**Q: Compaction keeps our marathon sessions manageable. What do we do if a Claude API message thread rules it out?**

Treat the two as competing options and measure each. A message thread lets calls after a conversation's first send only their new messages. Context editing (server-side clearing of older content) and compaction (summarizing history) serve the same long conversations, so a workload can want both. Where the thread excludes the lever you need, run one version with the thread and another with the lever, and compare the results.

If you keep the thread and adopt whatever is offered in the excluded lever's place, the model will read different content than before. Check recall on your eval again, because the earlier result doesn't cover the replacement.